Someone who wants to manage projects, tasks, and team workload in one place, and to do it from Claude, will find a marketplace entry built around that purpose. The entry lives at claude.com/marketplace/plugins/astravue, offers an "Add to Claude" link for adding it to Claude, and is called the Astravue App.